**Why your own builds can go offline after Claude builds in the macOS sandbox**

A Mac user's own builds can end up offline because of a server that Claude started inside Claude Code's sandbox and that is still running. To prevent this, Claude Code began instructing Claude to shut that server down, starting with version 2.1.359 on January 5, 2027. The server in question is the Bazel server, and the improvement was made for sandboxed Bazel on macOS.